**Q: We pushed our company's MCP server through `managedMcpServers` in Claude Desktop on 3P, and now developers say the servers from their project `.mcp.json` vanished in Code sessions. Is this a bug?**

No, that's expected. Once `managedMcpServers` has at least one entry that isn't `policy-only`, a Code session stops loading MCP servers that users define on Claude Code's side, whether in a project's `.mcp.json`, in `~/.claude.json`, or with `claude mcp add`. Claude Desktop does this by setting `strictPluginOnlyCustomization` to `["mcp"]` in the managed policy it supplies to the session.

Two groups still load: your managed servers, which the app connects and supplies to the session itself, and MCP servers bundled in plugins. A separately deployed Claude Code policy can replace this policy.